**A synced plugin reported as not loaded**

A developer may see Claude Code report that a plugin synced from claude.ai is not loaded while a plugin of the same name works. This is expected when a Team or Enterprise organization has delivered the plugin twice, once to the developer's claude.ai account through organization settings and once to the machine through managed settings. Only one plugin per name gets loaded, and the managed-settings copy wins. The situation is known as a name conflict.